A big budget and weeks of back-and-forth were once the cost of advertising on TV, according to one streaming TV platform's listing on the Claude marketplace, and the same listing says the job now takes a conversation. The claim comes from Vibe.co. After an advertiser connects Vibe.co to Claude, the planning, launch and optimization of streaming TV campaigns happen by talking with Claude.